**What extra Compose setting do I need to try the console on my self-hosted Claude Managed Agents server? My shell resets between commands.**

Trying the console on your server, where you can open a session, uses a `COMPOSE_FILE` value that names two files from the Docker Compose stack: `COMPOSE_FILE=docker-compose.yml:docker-compose.oidc.yml`. Because your shell doesn't retain variables, put that assignment in front of each `docker compose` command from the console step onward, not only the first one. Following the server's log, for instance, looks like this when combined with the prefix that keeps your shell's Anthropic variables away from the server:

```bash
COMPOSE_FILE=docker-compose.yml:docker-compose.oidc.yml \
  env -u ANTHROPIC_BASE_URL -u ANTHROPIC_API_KEY -u ANTHROPIC_AUTH_TOKEN \
  docker compose logs -f cma-server
```

An agent running the setup for someone should do the console step only if that person asks for it.